**Once my context crosses the threshold, Long Session asks Claude for a handoff a single time and then stays quiet for the rest of the session, right?**

Not quite. The Long Session plugin on the Claude marketplace tells Claude to write a handoff when the context passes a token threshold, and it does so once per 50k band rather than once per session. There is also a second trigger: Long Session tells Claude to write a handoff before running a plan that was approved late. The handoff itself is a document written so that a fresh Claude Code session can continue the work without the conversation that produced it.